**`EntityAlreadyExists` during the Claude Office add-in's Bedrock setup**

`EntityAlreadyExists` is an error that `aws iam create-open-id-connect-provider` can return during the Claude Office add-in's Bedrock setup, and it is fine. It means an OIDC provider for that issuer already exists, and the role will trust it. The provider's ARN is deterministic, following the pattern `arn:aws:iam::<account>:oidc-provider/<issuer>`. If the existing provider lacks a client ID that the add-in needs, the admin adds it with `aws iam add-client-id-to-open-id-connect-provider`.